`ant apply` supports a resources-as-code workflow for Claude Managed Agents. Through this command of the `ant` CLI, agents, environments and other Claude Managed Agents resources are kept as files in a repository, such as `./agents/summarizer.md` for an agent, where they can be version-controlled. After a run, the IDs needed to start a session with the applied agent and environment are available in `claude-lock.json`.